**Jamf's Claude Cowork review skill took 45 minutes, so I'm guessing they invented a brand-new process on the spot?**

No, the workflow was already proven. Anthropic's guide "Deploying Claude across your organization" explains that Jamf's HR team had run the performance review process by hand against its spreadsheet enough times to know exactly what "good" looked like. Encoding it as a skill took 45 minutes for that reason, and the skill just made the process repeatable. The guide presents the case as an illustration of the jump from Level 1, where Claude is handed real work and returns a finished deliverable, to Level 2, where that workflow is encoded as a skill.